A new hire at a city parks department inherits an undocumented link between Claude and the field-reservation system. It has started misbehaving, and he wants to know whether the current repair steps even apply to it.

That depends on whether this MCP tunnel is a research preview tunnel. Its page in claude.ai tells: an Owner or Primary Owner opens it from **Organization settings > Tunnels**. Any one of three signs marks a research preview tunnel:

- a **Beta** badge
- a **Beta token**
- no **Connect tokens** section

If one of them shows, the release matters. The Claude Enterprise MCP tunnel troubleshooting instructions apply to a research preview tunnel only on release 3.0.0 or later. On an earlier release, he has two options: follow the procedure for upgrading from research preview, or contact the department's Anthropic account team.